Marcus has just inherited his company's automation setup from a colleague who left. Before changing anything, he wants an inventory: what is linked to what, which environments exist, and what record of activity is kept.

The Celigo connector for Claude includes a set of tools that list resources on Celigo's integrator.io platform. Among them are these eight:

```
list_connections
list_apis
list_exports
list_environments
list_file_definitions
list_ai_agents
list_guardrails
list_audit_log_entries
```

Each name says what it lists: connections, APIs, exports, environments, file definitions, AI agents, guardrails and audit log entries. For Marcus's question, list_connections, list_environments and list_audit_log_entries map most directly. He adds the Celigo connector from its page in the Claude marketplace, using the "Add to Claude" link.